After a week of bug triage, Amara has dozens of finished Claude Code sessions piled up and has been deleting them one row at a time. She also worries about losing a conversation she might want to reread.

Agent view, the research-preview list of background sessions opened with `claude agents`, can clear a whole group at once. Amara selects the `Completed` group header and presses `Ctrl+X`. After she confirms, every session in that group is deleted, except any that Claude Code refuses to delete. `Completed` includes failed and stopped sessions as well as finished ones, so it's worth a glance first.

Deleting doesn't erase the conversation. The transcript stays on her local machine and remains available through:

```bash
claude --resume
```